**Q: Our onboarding is different for every new volunteer, depending on who happens to be in the office. How much of that process can Claude actually map out?**

Claude maps the whole path in Claude Academy's volunteer management example. The onboarding guide it produces for a tutoring nonprofit is a step-by-step process that begins at the initial inquiry and ends at the volunteer's first assignment. Inside are welcome materials, a 4-week onboarding timeline with activities laid out phase by phase, background check procedures and training modules. The guide also contains a 15-page volunteer handbook covering policies, procedures, safety protocols and program information. Inconsistent onboarding was one of the problems that the example nonprofit described in its prompt.